An estimator at a roofing company has a folder of thirty old proposals with unhelpful file names. She cannot tell at a glance who each one went to, how much was asked for, or how it turned out.

The grant-rfp-writer skill in Anthropic's Small Business plugin handles such a pile by indexing every past submission with the same fields:

- funder or agency
- opportunity title and number
- date
- amount requested
- outcome
- the score or debrief, if there was one

Both won and lost submissions go into the index, because the skill regards past applications and proposals as the single most valuable input to every future draft. The last field matters most on lost bids. The skill holds that losses are more instructive than wins, since a debrief with a low section score shows exactly what to rebuild.